**An upgraded claude.ai project of ours has no tags, though the classic version was tagged. I was told tags always transfer.**

"Normally" is more accurate than "always". An upgrade archives the classic project and creates a project in the new projects experience, and that upgraded project normally gets the classic project's tags. The exception is by date: projects upgraded on or before November 30, 2026, might need their tags added again.

If your upgrade falls in that window, add the tags again using the upgraded project's own ID with the project tag endpoints (beta, header `ce-project-tags-2026-10-09`). Don't use the classic ID for this, because a tag set with it after the upgrade stays on the classic project.